**Q: We're already in the Cyber Verification Program and a couple of other Anthropic access programs. Will any of them clash with Enterprise Frontier Safeguards?**

The Cyber Verification Program is fine: it can be combined with Enterprise Frontier Safeguards (EFS, in beta). The others need checking, because some Anthropic access programs can't be used together with EFS.

Before applying on Claude Platform, Claude Platform on AWS, or Claude Models on Google Cloud (Anthropic managed), list the programs that your organizations use and share that list with your Anthropic account team or with Anthropic support (https://support.claude.com/en/articles/9015913-how-to-get-support).